**Building an allowlist for thinking on Claude Platform**

An application that lets administrators pick a Claude model and a host can check the choice against two lists before offering thinking, the reasoning that Claude does ahead of an answer.

**List one: model IDs that support thinking**

| Family | IDs |
|---|---|
| Fable | `claude-fable-5-2`, `claude-fable-5-1`, `claude-fable-5` |
| Mythos | `claude-mythos-5-2`, `claude-mythos-5-1`, `claude-mythos-5`, `claude-mythos-preview` |
| Opus | `claude-opus-5-6`, `claude-opus-5-5`, `claude-opus-5`, `claude-opus-4-8`, `claude-opus-4-7`, `claude-opus-4-6`, `claude-opus-4-5-20251101` |
| Sonnet | `claude-sonnet-5-6`, `claude-sonnet-5-5`, `claude-sonnet-5`, `claude-sonnet-4-6` |
| Haiku | `claude-haiku-5-5`, `claude-haiku-4-5-20251001` |

That makes 20 IDs: three Fable, four Mythos, seven Opus, four Sonnet, and two Haiku. Copy them exactly. Two end in a date, `claude-opus-4-5-20251101` and `claude-haiku-4-5-20251001`, so a pattern that expects only a family and a version number would reject valid entries.

**List two: platforms**

- Claude API
- Amazon Bedrock
- Amazon Bedrock (bedrock-runtime)
- Claude Platform on AWS
- Claude Models on Google Cloud (Anthropic managed)
- Claude Models on Google Cloud (Google managed)
- Microsoft Foundry

Thinking has stable status on all seven, so none of the entries needs a beta marker in the admin screen.

**Help text.** If the screen describes the feature's data handling, it should give the statement in full: thinking is eligible for zero data retention (ZDR), and restrictions apply to Covered Models. Dropping the second half would overstate the eligibility.